**Q: I'm about to install my first Claude Code plugin. It's just some extra prompts and commands, right? How much damage could it really do?**

A Claude Code plugin can do much more than add prompts. Once installed, it can execute arbitrary code on your machine, and that code runs with your user privileges. Prompt-like content such as skills and commands is only one part of what a plugin may carry. It can also include hooks and monitors that run as shell commands, servers that Claude Code starts as processes, and executables. For that reason, review every Claude Code plugin before you install it, rather than installing first and inspecting it afterward.